The startup tool listing is the only time a Claude Managed Agents (beta) self-hosted sandbox worker asks a wrapped MCP server what it offers. In Python, the worker builds its tools from that one response before `EnvironmentWorker` starts running:

```python
await mcp_session.initialize()
listed = await mcp_session.list_tools()
mcp_tools = [async_mcp_tool(tool, mcp_session) for tool in listed.tools]
```

A tool that the server gains afterward is not picked up, and the worker cannot add tools to a running session. The new tool has to be declared, and the worker restarted.